Kenji has added both input forms and an "open this link" prompt to his Model Context Protocol (MCP) client, yet no server ever asks his users anything. His requests carry no hint that the client can handle such questions.

The missing piece is the capability declaration for elicitation, the MCP feature that lets servers request information from users through the client. In the 2026-07-28 specification, a client that supports elicitation MUST declare the `elicitation` capability in `_meta.io.modelcontextprotocol/clientCapabilities`, and it must do so on each request. Servers MUST NOT send elicitation requests in modes that the client does not support.

Since Kenji's client handles form mode (structured data through the client) and URL mode (navigation to an external URL), he lists both:

```json
{
  "_meta": {
    "io.modelcontextprotocol/clientCapabilities": {
      "elicitation": {
        "form": {},
        "url": {}
      }
    }
  }
}
```